**The AirOps AI Marketing Platform: An Overview**

The AirOps AI Marketing Platform is a product for marketers that appears in the Claude Marketplace. Its listing places it in the category "AI Search Platform" and marks it as powered by Claude. The tagline on the listing states the product's aim: "Turn AI discovery into revenue with AEO strategy, multichannel execution, and agents for marketers."

AirOps, the company behind the product, names marketing leaders as its audience. It says it helps them win AI search by three means: strategy, content systems, and multichannel execution. Multichannel execution appears in both the tagline and this description, and the platform's listed activities span several channels, including a brand's published content, third-party sites, creator and social content, and online communities.

In AirOps' account, the offering combines software and people. The platform and its agents are powered by Claude and are supported by AirOps' own team of experts. AirOps says the platform and agents help marketers do three things: analyze brand performance, execute strategy across key channels, and stay ahead of competition.

AirOps groups what users can do with the platform into four activities:

1. Build an AI content program.
2. Earn trusted third-party placements.
3. Amplify influential voices and channels.
4. Engage key communities.

These descriptions of the platform's purpose and benefits are AirOps' own claims, as presented in its Claude Marketplace listing.